One second at the low end and 86400 seconds, a full day, at the high end: that's the span available for limiting a single wait while an async tool call runs on the Claude Messages API. The limit must be an integer, so `0`, `2.5` and `90000` all fall outside what's valid. It's set through the optional `max_wait_seconds` property on the `tools` entry for the wait tool, `wait_20261101`, available with Claude Opus 4.8 and newer models. Your application is what holds a wait to that length.

```json
{ "type": "wait_20261101", "name": "wait", "max_wait_seconds": 86400 }
```